Claude Platform on AWS supports the code execution tool, which runs code in Anthropic's managed sandbox, along with all tool use capabilities. It offers full SSE (server-sent events) streaming, batch processing and the Files API. Prompt caching is available with the 5-minute TTL, the 1-hour TTL and automatic caching. Adaptive thinking and the effort parameter take the same parameters as on the Claude API, as does extended thinking on the models that support it.